A platform engineer had arranged for Claude Code's shell commands to pass without questions as long as they ran in isolation. He also kept a broad rule asking before any shell command, assuming isolated ones were exempt. After updating, prompts began appearing for those commands too.

This follows from how auto mode treats the sandbox. Claude Code 2.1.345 (December 10, 2026) changed auto mode to check sandboxed Bash commands like any other command. Two consequences were listed. The setting `sandbox.autoAllowBashIfSandboxed` no longer approves them, and an ask rule on all of `Bash` asks for them too. The engineer's prompts come from that broad ask rule, which now reaches sandboxed commands in auto mode. He should review whether he still wants a rule covering all of `Bash`, since the sandbox setting will not bypass it in auto mode.